To make sure nobody misses a confirmation, a plugin author shows it twice, once in the strip above the Claude Code prompt and once in another place. Users find the duplicate noisy. He only needs the second copy when someone has hidden the strip.

His plugin is a mod, which draws through a `ui.render` hook, and the strip is the band. In the terminal a user can collapse the band to one row, which hides everything mods draw there, and a mod can't expand it again. The mod's `ui.render` hook keeps running while the band is collapsed, though, and it can read `e.props.isCollapsed`:

```javascript
const hidden = e.props.isCollapsed
```

With that value, he shows the confirmation elsewhere only while the band is collapsed. `isCollapsed` requires Claude Code v2.1.321 or later.